A dance-studio franchise has two hosts relaying Claude's requests to its class-roster server, both set up by hand. The admin plans to replace the shared secret on Friday evening and update the machines on Monday.

That gap is risky. With MCP tunnels for Claude Platform (research preview) deployed on Docker Compose without programmatic access, rotation starts by clicking **Rotate token** on the tunnel detail page in the Claude Console, and the click invalidates the current token immediately. From then until `TUNNEL_TOKEN` is updated and the cloudflared container restarted on every host, a host whose cloudflared restarts, through a crash or a reboot, cannot reconnect.

She should do both halves in one sitting. Right after clicking, she runs this from `mcp-tunnel/` on each host, using the new token from the Console:

```bash
export TUNNEL_TOKEN='eyJ...'
docker compose up -d cloudflared
```